The `tool_result` block, which carries a tool's output to Claude, accepts `cache_control` directly in some tool runners (beta) and not in others. PHP sets it on that block by pushing a hand-built result with `pushMessages()`. Ruby sets it there by editing `runner.params[:messages].last`. The Go and Java runners do not currently allow it on the outer block, so their tools put the marker on the inner content blocks they return, through `CacheControl` in Go and `cacheControl` in Java.

```ruby
block[:cache_control] = {type: "ephemeral"} # Ruby: on the tool_result block
```

```java
// Java: on the inner text block
BetaTextBlockParam.builder()
    .text(largeResult)
    .cacheControl(BetaCacheControlEphemeral.builder().build())
    .build()
```